**Q: I've been assuming that archiving a session in the Claude Platform's beta Bedrock API is just the DELETE call. Is it?**

No, Delete Session and Archive Session are two separate endpoints. In the beta Bedrock API, `DELETE` on the session's path deletes it, while archiving is a `POST` to the `archive` sub-path. The full set of session operations looks like this:

```
POST   /anthropic/v1/sessions                        create
GET    /anthropic/v1/sessions                        list
GET    /anthropic/v1/sessions/{session_id}           get
POST   /anthropic/v1/sessions/{session_id}           update
DELETE /anthropic/v1/sessions/{session_id}           delete
POST   /anthropic/v1/sessions/{session_id}/archive   archive
```

Three methods share `/anthropic/v1/sessions/{session_id}`: `GET` fetches the session, `POST` updates it and `DELETE` removes it.